A property-management startup already runs a hosted server that lists maintenance tickets over the Model Context Protocol (MCP), a standard way to expose tools to a model. The developer wants a Claude Managed Agents agent to call it and wonders where the connection starts.

With the MCP connector in Claude Managed Agents (beta), the connection starts on Anthropic's side. The ticket server therefore has to offer an HTTP endpoint that Anthropic can reach. There are two ways to meet that condition: the endpoint is reachable directly, or it is reached through an MCP tunnel. A server listening only on the office network, with no tunnel, is out of the connector's reach. For that case, a worker in a self-hosted sandbox can act as the MCP client and serve the server's tools as custom tools.